To keep a receiving skill such as `ap-processor` or `speed-to-lead` from redoing work, a handoff in Anthropic's Small Business plugin carries what triage has already established. That means the bucket the email had been sorted into, whatever deadline or amount was pulled out of it, and whether someone at the business has answered already. The skill that supplies these three details with each handoff is inbox-manager.